# Memo to the architecture group: terms of use for scheduled agents

**Subject:** Claude Managed Agents scheduled deployments

You asked what we take on by letting an agent start its own sessions on a cron schedule. Four points matter.

**Maturity and reach.** Scheduled deployments are in beta on every model and are reached through the Managed Agents API. Requests need the beta header `managed-agents-2026-04-01`. Three platforms offer the feature, all in beta: the Claude API, Claude Platform on AWS, and Claude Models on Google Cloud (Anthropic managed).

**Retention.** Managed Agents is not eligible for zero data retention (ZDR). The single exception is self-hosted Managed Agents under Legacy ZDR. A session is a stateful resource, and its transcript stays stored until someone deletes it.

**HIPAA.** Managed Agents is not HIPAA-eligible. That status extends to all of its sub-features, so scheduled deployments share it. The endpoints to which the ZDR and HIPAA status applies are:

- `/v1/agents`
- `/v1/sessions`
- `/v1/environments`

**Access control on Google Cloud.** If we choose Claude Models on Google Cloud (Anthropic managed), taking away a creator's Google Cloud access will not halt the deployments that person set up. They go on running, and stopping one takes an explicit pause or archive. In the Python SDK:

```python
client.beta.deployments.pause(deployment.id)
```

or, when the schedule should end for good:

```python
client.beta.deployments.archive(deployment.id)
```